**Switching off Cowork without losing sight of old tasks**

A consultancy is pausing Cowork for a quarter, and Anders, a project lead, has started copying finished task results into documents because he expects them to vanish from Claude Desktop.

The copying isn't needed to keep them readable. In Claude Desktop v2.37337.1 (2026-10-13), setting the managed configuration key `coworkTabEnabled` to `false` left Cowork tasks listed in the sidebar, where they opened read-only instead of disappearing. Anders can view his tasks but cannot change them.

His administrator also keeps `modelCatalogEnabled` at `false` and wonders where the model picker gets its labels. The same release answered that: with `false`, picker names, descriptions and effort options came from the catalog bundled with the app. Both behaviors began in v2.37337.1, so the administrator updates devices before turning Cowork off.